To build replay fixtures for a podcast show-notes tool, a developer wants to read the HTTP body of a Claude API response line by line in her own code and write each line to a file. She also worries about leaving a response open if her loop fails halfway.

The Anthropic Python SDK offers `.with_streaming_response` for streaming the response body yourself. It is used as a context manager, meaning inside a `with` block, and this is required so that the response is reliably closed.

```python
from anthropic import Anthropic

client = Anthropic()
with client.messages.with_streaming_response.create(
    max_tokens=1024,
    messages=[{"role": "user", "content": "Draft show notes about beekeeping"}],
    model="claude-opus-5-6",
) as response:
    print(response.headers.get("request-id"))

    for line in response.iter_lines():
        print(line)
```

Headers are readable inside the block, and `iter_lines()` delivers the body line by line. She replaces `print(line)` with her file write.